Arjun maintains a game backend and wants its tool server to travel with the code, so any session on that repository gets it. Committing `<repo>/.mcp.json` does this. The file holds project-scope MCP servers, which are auto-approved in Claude Code cloud sessions outside a project thread. If a session has several repositories, at most one repository's file loads.

His server still didn't appear, because the company's self-hosted environment (public beta on Team and Enterprise plans) starts its runners with `--trust-workspace false`. Under that flag, sessions skip the file's servers unless they are approved by settings the repository doesn't commit. One such setting is `enabledMcpjsonServers` in the host's `~/.claude/settings.json`. This requires Claude Code v2.1.319 or later. An approval committed to Arjun's repository wouldn't count, so he asks the platform engineer to approve the server on the runner host.